The `examples/` directory in the GitHub repository anthropics/anthropic-sdk-csharp is left untouched by the code generator that produces most of the Anthropic SDK for C#. The repository's CONTRIBUTING.md states the rule without conditions: "The generator will never modify the contents of the `examples/` directory." Files that a contributor adds or edits there are therefore not changed when the SDK's code is generated again.